The warehouse team has launched a second server for its inventory service, and an administrator wants Claude Tag to send the same stored login there too. He plans to send only the longer host list. With the Claude API's beta Update Bundle Credential endpoint (`POST /v1/organizations/claude_tag/bundles/{bundle_id}/credentials/{credential_id}`), that is not enough. A Bundle credential is a secret that a Bundle holds for an outside service, and the request must include that secret in two cases: when the update lets the credential match requests that it did not match before, and when it changes a setting in `auth`. Adding a host is the first case, so for a `basic` credential his body carries the login again:

```json
{
  "allowed_hosts": ["stock.example.com", "stock2.example.com"],
  "auth": {
    "type": "basic",
    "username": "inventory-bot",
    "password": "<password>"
  }
}
```